Two annoyances recur for a developer of a restaurant reservation widget. The agent's first push gets refused in session after session, and its patches sometimes ignore commits that colleagues landed an hour earlier.

Both come from how self-hosted Claude Managed Agents handles a repository, and the prompt fixes both. The server tells the agent which branches are allowed only after it has refused a push, so the prompt should name the target branch. The server also never refreshes the clone in a session's sandbox, so the prompt should ask the agent to fetch newer commits.

With `refs/heads/agent/` listed in `git.allowed_push_refs`, the setting for pushable branches, a suitable prompt is:

```text
Fetch the newest commits first. Fix the time zone bug in the
booking form, then push your work to agent/timezone-fix.
```